**Worked example: a gateway in front of the Claude API hides the model list**

A team runs a self-hosted Claude Managed Agents server with the default `inference.provider` value, `anthropic`, which sends model calls to the Claude API. The team has also set `ANTHROPIC_BASE_URL` to a gateway of its own. A developer tries to save an agent that uses a model released after the server's version, and the save returns `model is not supported`.

**Diagnosis.** On the `anthropic` provider, that error means the server hasn't found the model. A gateway named in `ANTHROPIC_BASE_URL` might not serve the model list, and the operator confirms that this one doesn't.

**Fix.** The operator adds a model entry, which describes the model in the server's own settings. With the entry in place, the server can use the model without reading the list.

**First detail in the entry.** The operator sets `effort_default`. Leaving it out would allow the newer model to inherit the default effort level of an earlier model.

**Second detail.** The developer's application sends `system.message` events. Those events are off by default for a model newer than the server's release, and that default holds under every inference provider. The operator reads up on the model entry setting `system_message_supported` before deciding to turn them on.

**Finish.** Because the settings changed, the operator restarts the servers, and the developer saves the agent again.